**Can I see what the Claude Enterprise MCP tunnel chart will create before I install it?**

Yes. Render the Helm chart locally and read the result before anything reaches your Kubernetes cluster. Run the command from the directory that holds your `values.yaml`, and fill in the chart version and digest that you verified:

```bash
helm template mcp-tunnel \
  oci://us-docker.pkg.dev/anthropic-public-registry/charts/tunnel:<chart-version>@<chart-digest> \
  -n mcp-tunnel \
  -f values.yaml > rendered.yaml
```

The output file, `rendered.yaml`, holds the manifests for the tunnel stack, the components that you deploy in your cluster for the tunnel. Review it before you install. The same file is what you apply if you deploy with `kubectl apply` or Kustomize.